`--model default` in Claude Code, like a Default pick of the model, selects the default model. Claude Code 2.1.332 (November 25, 2026) changed what both do when that model isn't available: they move to an older model instead of stopping with an error. In auto mode the move is limited to a model that auto mode accepts.

```
claude --model default
```